Over SSH, inside tmux, Dmitri runs background Claude Code tasks against one GitHub repository and one GitLab project. He keeps a scratch file that maps each task to the review it opened, and it is always out of date.

Agent view (`claude agents`, in research preview) tracks this for him. When a session opens a pull request, Claude Code adds a label at the right edge of its row, linked to that pull request. The label reads `#1234` for a pull request and `!1234` for a GitLab merge request. After he sends the session a follow-up, the label stays while the row returns to live progress.

Claude Code emits the link even when it can't detect hyperlink support, as happens over SSH or tmux. If Dmitri prefers plain text, he sets `FORCE_HYPERLINK=0`, and the label renders without the link.